**`pause_turn` and the default of 10 iterations**

`pause_turn` is returned by the Claude Messages API when its server-side sampling loop hits the iteration limit while running server tools, such as web search, which the API runs rather than the developer's code. The limit defaults to 10 iterations and is counted for each request. Because a turn that needs more iterations ends in this state unfinished, every agent loop that uses server tools should include handling for this `stop_reason` value.